Five seconds is how long Claude Code waits for a custom command that produces `@` file path suggestions; after that it stops waiting. While the command runs, it can read `CLAUDE_PROJECT_DIR` and the other environment variables that Claude Code provides to hooks, because the set of variables is the same. Both the time limit and the environment apply to the shell command configured in the `fileSuggestion` setting.